Comparing rounds of an eval hill-climb on a Claude app calls for quality, speed and cost side by side, starting from a baseline numbered 0. One row per round supplies that: round, change (one line), test, train, s/turn, out toks, tool calls, `$/run` and spend. A closing line then states where things stand, as in this illustration:

```
Best so far: round 1 (test 0.70). Next: combine round-1 rule with `effort=medium` and re-check latency.
```

Rows and closing line together form the status table layout of the `/claude-api hillclimb` loop.